Context usage on Claude Haiku 4.5 includes thinking tokens in the request that returns a tool result, even though that model normally discards earlier thinking. The thinking block generated with the tool request stays with its result and takes up context window space until the user speaks again. The same holds on the Claude API for the other models that strip previous thinking blocks: earlier Haiku models, Opus models older than Claude Opus 4.5 and Sonnet models older than Claude Sonnet 4.6.